**Feature spec: a `/stop` command for a terminal client on Claude Managed Agents**

*Purpose.* A user of our TypeScript terminal client types `/stop` (aliases: `/cancel`, `/nevermind`) to halt the agent.

*Implementation.* The command sends a single event:

```ts
await client.beta.sessions.events.send(sessionId, {
  events: [{ type: 'user.interrupt' }],
});
```

*Ordering.* Ordinary user events wait in a server-side queue. `user.interrupt` goes ahead of any pending user messages and forces the session into `idle`, so the command does not sit behind text that the user typed earlier.

*What the agent sees.* The agent stops mid-task and never receives the interrupt as a message. After `/stop`, the client prompts "What should the agent do instead?" and sends the reply as a follow-up `user` event.

*Status line.* An interrupted turn ends with `stop_reason: end_turn`, the same value that a naturally completed turn carries. No stop reason is specific to interruption. The client therefore sets a local flag when it sends the interrupt, and it prints "Stopped" or "Done" based on that flag.

*Outcomes.* An outcome is a rubric-graded iterate loop started with `user.define_outcome`. If one is active, the interrupt marks `span.outcome_evaluation_end.result: "interrupted"`.

*Budget pause.* A session created with a budget pauses with `stop_reason: budget_reached` when it reaches its cap. In that state the platform accepts the interrupt and ignores it. The event is never persisted, nothing changes, and an active outcome is not marked as interrupted. The client should show "Paused at budget" here rather than "Stopped", and it should not expect to find the interrupt in the event history.